Sam maintains a pest-identification helper for orchard growers, built on the Claude API. He needs per-token prices for a spending review, and Anthropic's Pricing page won't load. His organization does hold a credential for the Usage and Cost Analytics API (individual accounts have none), so he can work out effective realized rates: what each token actually cost.

He reads two reports over an identical range:

```
GET /v1/organizations/analytics/cost
GET /v1/organizations/analytics/usage
```

The first returns amounts in cents and the second returns token counts. For each Claude model, the rate is the `/cost` amount divided by the matching `/usage` count, which yields cents per token. Before dividing, Sam removes every row whose service tier is `priority`, since token cost on those rows reads zero. Both calls are report reads rather than model calls, so they consume no tokens.